The header of a Claude for Manufacturing live dashboard carries two clocks, written *Updated [timestamp] · data as of [timestamp]*. "Updated" is the time this run published the page. "Data as of" is the time of the newest source that the numbers rest on. A fallback page, offered in the conversation because it was not published, shows *Generated [timestamp] · data as of [timestamp]* in place of the *Updated* form.